Health and beliefs are examples of topics that Claude's Memory feature leaves out of what it remembers unless the user chooses otherwise. A person who wants such topics included has to turn on a setting first. According to the Claude changelog, that setting is named "Include sensitive topics in memory".